**Looping until `end_turn`**

A `stop_reason` of `end_turn` is the exit condition for code that continues a paused Claude API turn without SDK help. Until it appears, each paused response that supplies a resumption token is answered with the same request as before, extended by an assistant message holding the complete blocks gathered so far, with the latest token in the `resumption` parameter. Every further pause contributes more blocks and a newer token. This loop is the manual way to use Resumable Messages, currently in beta.